Tomasz, a retired surveyor who uses Claude on the Free plan for genealogy research, heard from his daughter that Claude nudges her to step away after a long day. She pays for Max, and he assumed he would need to upgrade to get the same thing. He does not. Break reminders, which nudge a person after a chosen amount of daily time with Claude, and quiet hours, which add light friction during reserved time windows, are available on the Free, Pro, Max, and Ultra plans. On all four plans they are in beta. Tomasz can enable either control from Claude on the web or Claude Desktop, under Settings > Wellbeing, or Settings > Time and focus if he has the older Settings layout.